**Mid-conversation format changes in structured outputs**

The format in Claude API structured outputs is the schema-defined shape that a response must follow. Changing it in the middle of a conversation invalidates the prompt cache, which holds the already processed prefix of the prompt for reuse. Input that is no longer cached adds to the time to first token (TTFT). If the replacement schema is new or changed, it also pays a one-time wait while it compiles. A latency-sensitive conversation should therefore keep one format from start to finish where the task allows.